Someone who receives a DMCA takedown notice may want to know whether the sender's claim holds up. Anthropic's claude-for-legal repository offers triage for that situation but stops short of validating the claim. What the user gets is a structured read in which each authority carries a flag for subject-matter-expert verification. The triage is run with `/ip-legal:takedown --respond`, a mode of the takedown skill in the ip-legal plugin, which presents four options: comply, counter, engage or ignore.